Tenant administrators in Claude for Government can open the Config page of any organization in the tenant and act on that organization's behalf. Organization owners have a narrower view and see only their own organization. The Config page, found at **Settings > Config** in the admin portal, is where product behavior such as session limits, available products and telemetry is set.